**Protected characteristics as a restricted topic in smart reports**

Protected characteristics is one of the seven restricted topic categories in Claude smart reports, which analyze team usage of Claude on Claude Enterprise plans. The category covers eight attributes: race, ethnicity, national origin, religion, gender identity, age, disability, and immigration status. A report's custom questions can't ask about them. Sessions that Claude identifies as involving them are used only for aggregate analysis and appear without a session summary, under guardrails that can't be turned off.